For a photo printing service's partner SDK, a Go developer drafts a conversation in two turns: one message holding the retrieved article, and a second holding the partner's question. The goal is an answer drawn from that article, with references.

One user message can hold both. The Claude API supports RAG (retrieval-augmented generation, answering from fetched text) with citations through `search_result` blocks, and the Anthropic Go SDK's `anthropic.NewUserMessage` takes the search result block and the question together. The block has citations enabled, and the question follows as a text block:

```go
response, err := client.Messages.New(context.Background(), anthropic.MessageNewParams{
    Model:     "claude-opus-5-6",
    MaxTokens: 16000,
    Messages: []anthropic.MessageParam{
        anthropic.NewUserMessage(
            anthropic.ContentBlockParamUnion{OfSearchResult: &anthropic.SearchResultBlockParam{
                Source:    "https://docs.example.com/auth",
                Title:     "Authentication",
                Content:   []anthropic.TextBlockParam{{Text: "Send the API key in the Authorization header."}},
                Citations: anthropic.CitationsConfigParam{Enabled: anthropic.Bool(true)},
            }},
            anthropic.NewTextBlock("How do I authenticate?"),
        ),
    },
})
```

Each `TextBlock` in `response.Content` carries the cited text on its `Citations` field.